# Design note: what a managed hook can trust on an SSH remote machine

When a plugin's hook is moved into Claude Code managed settings for Claude Desktop SSH sessions, one property shapes the layout: the hook runs under each user's own login. A user can get around it. So can Claude, where it's allowed to change that user's files. No setup step makes the hook tamper-proof, and a limit that users can't lift needs the machine's own accounts and permissions.

Within that boundary, the deployment uses three file locations, each with different access.

**The scripts' folder.** The hook definition comes from the plugin's `hooks/hooks.json`, and the scripts it runs are copied to a folder on the remote machine together with the files they read. Every user that the hook applies to gets permission to read the folder and run the scripts. Only an administrator may write to the folder or its contents, and the same restriction extends to its parent folders.

**The secrets file.** Other users of the machine can read the scripts and the hook, so a secret such as a token doesn't belong in either. The script reads it from a file that is readable only by the people the hook applies to. This doesn't hide it from Claude, which runs as those people and can read the same file. The secret must be one that the organization is willing to give to those users and to Claude.

**The data folder.** Hook arguments containing `${CLAUDE_PLUGIN_DATA}` are removed. The script creates a folder in `$HOME` and uses it where the variable or the argument was. Users can change files there, so the hook's decision must not rest on anything stored in it.